Download Code Artifact Content, a Compliance API endpoint, returns the latest version of any Artifact that is neither a Claude Doc nor a Claude Sheet. If the request sets `multi_file_format=zip` and that version has more than one file, the response is a ZIP archive of those files. Some Artifacts keep content outside their versions' files, such as data saved while people use them and files uploaded separately from a version. A single-file download lacks that content, and a ZIP includes it only if its index, `files.json`, lists it.